After a failed or unfinished replacement of a certificate authority (CA), or after a CA is lost, a proxy in a Claude Enterprise MCP tunnel might go on serving the old server certificate. That proxy could be on an added host. Printing fingerprints can miss the old CA, so the engineer takes its fingerprint from the team's records and puts it on the expected list. The tunnel check names this step "Add any other CA that a proxy might still serve."